The Wordsmith case study published by Anthropic says legal documents require precise formatting, specific language and contextual understanding, and that existing solutions produced "homogenized" documents that looked AI-generated. Ross McNairn, CEO of the legal technology company, said a really average homogenized NDA (non-disclosure agreement) is not that helpful. In his view, output that structurally understands the blueprint of a good legal document brings you into "a whole different league of usefulness."